`.claude/settings.json`, the shared project settings file that a team commits, is read by Claude Code from the session's primary working directory. To use a copy committed at the repository root, start Claude Code at that root. The personal file `.claude/settings.local.json` follows a different rule: in a git repository Claude Code generally uses the one at the root even when you start in a subdirectory.